**How `betaStandardSchemaOutputFormat(schema, options?)` uses a schema**

`betaStandardSchemaOutputFormat(schema, options?)`, a beta structured-output helper in the Anthropic TypeScript SDK, uses two interfaces of a Standard Schema object. It reads `~standard.jsonSchema`, the Standard JSON Schema interface, to derive the JSON schema sent to the API. It then validates and parses the response with the schema's synchronous `~standard.validate`. Some libraries or versions don't implement `~standard.jsonSchema`. For those, supply the JSON schema yourself through the `jsonSchema?: Record<string, unknown>` option.

```ts
const format = betaStandardSchemaOutputFormat(schema, {
  jsonSchema: {
    type: 'object',
    properties: { primes: { type: 'array', items: { type: 'number' } } },
    required: ['primes'],
  },
});
```